Renaming a function across a project shows how the built-in tools of Claude Managed Agents divide the work. Matching filenames by pattern is `glob`, and finding the old name by regex is `grep`. Viewing a file is `read`, replacing the string is `edit`, and saving a new file is `write`. Running the tests in a shell session is `bash`. Searching the web would be `web_search`, and fetching a URL would be `web_fetch`. All eight ship in `agent_toolset_20260401`.